# Design note: where the collector setting lives depends on how you authenticate

Office agents, the Claude add-in for Microsoft Office, can export traces to an OpenTelemetry collector run by the organization. Once a collector is configured, every user turn is reported as a tree of spans recording the prompt, the model calls, tool executions, file uploads, and context compaction events; file upload spans are limited to users signed in with a Claude account. Where that collector is declared depends on how the organization authenticates with Claude.

**Claude Enterprise (OAuth).** The configuration is a single organization-wide setting. An organization administrator enters it in the Claude.ai admin console under Organization settings > Office agents. The `otlp_endpoint` field holds the collector's base URL, with HTTPS strongly recommended, and the add-in adds `/v1/traces` to it. The optional `otlp_headers` field holds authentication headers in the OpenTelemetry spec form `key1=value1,key2=value2`.

**Direct provider.** A deployment on Amazon Bedrock, Google Vertex AI, or a gateway authenticates against its own model provider, not Claude.ai. The collector is supplied through one of three channels:

1. a URL parameter in the add-in manifest,
2. an Azure Entra ID directory extension, or
3. the response from a bootstrap endpoint, a JSON endpoint that the organization hosts and the add-in calls at startup.

All three channels use the same two keys, `otlp_endpoint` and `otlp_headers`. They are valid for Microsoft Office deployments only, and Google Workspace add-ins are configured separately.

A team planning a rollout therefore settles the authentication mode first. An Enterprise OAuth organization needs an administrator with access to the admin console, while a Vertex AI deployment needs work on its manifest, its Entra directory, or its bootstrap endpoint.